A sports-statistics publisher has three workspaces on Claude Platform. The match-recap writer keeps data for 30 days, the trivia generator has its safety data written to the publisher's own bucket, and in the caption tool's workspace Anthropic doesn't store prompts or responses. A developer has been asked which of the three can take the company's encryption key.

Customer-managed encryption keys (CMEK) can be attached to only two kinds of Claude Platform workspace:

- one with Standard data retention (30 days), like the match-recap writer's
- one that uses Enterprise Frontier Safeguards (EFS, in beta), like the trivia generator's

The caption tool's workspace uses legacy zero data retention (Legacy ZDR) and doesn't qualify. CMEK encrypts stored data, and Legacy ZDR leaves Anthropic with no stored prompts or responses. Under EFS there is something to encrypt: the Sealed Safety Data that goes to the customer's bucket.